**Q: New to all this. When I type a question into an AI chat, is the model looking the answer up on the internet?**

Not by default. An AI model has no real-time browsing unless a feature such as web search is enabled. It also has no lived experience to draw on. As Claude Academy's AI Capabilities and Limitations course explains, the model knows what it was exposed to during training, and only that. When you get an answer with no tools involved, the model's own knowledge behind it comes from training data, which stops at a fixed date known as the knowledge cutoff. To get information from beyond training into an answer, turn on web search or provide the documents and context yourself.